The MotherDuck integration in the Claude marketplace gives users a natural-language way to work with their MotherDuck data warehouse. According to its listing, users can do three kinds of things with their data this way: explore it, visualize it and manage it. The listing adds that no SQL skills are required for any of this.